**What is neimo., and who makes it?**

neimo. (written in lowercase with a trailing period) is a regulatory research assistant for children's digital safety, made by k-ID. It appears as a plugin in the Claude marketplace, and its listing has an "Add to Claude" button for adding it to Claude. The subject matter is regulation concerning children online: k-ID's listing describes neimo. as answering questions about age thresholds, parental consent, data protection, advertising limits, and enforcement. Coverage is given as 200+ markets, and the listing says the answers come from a knowledge base that k-ID's legal team maintains.